**I've got $5 in and $25 out for Claude Opus 5. Is that all I need, since cache reads are the same discount on every model?**

No, and the second assumption will skew your numbers. The price of a prompt caching read differs by model. On Claude Opus 5 it is $0.50 per million tokens, which is 10% of the $5 base input price, while Claude Opus 5.6 charges 5% of its base input price and Claude Fable 5.2 charges 2.5%. Cache writes have their own rates too: on Claude Opus 5, $6.25 per million tokens for a 5-minute write and $10 for a 1-hour write. Batch API requests are 50% off input and output.

The Claude Platform Pricing page carries the full price list, with batch discounts and prompt caching rates included:

https://platform.claude.com/docs/en/about-claude/pricing